**Who handles what: a responsibility guide for Claude Enterprise MCP tunnels**

An MCP tunnel in Claude Enterprise splits security work between Anthropic and the organization that runs the tunnel client, the proxy and the MCP servers. Use this table to decide whether a task needs an owner on your team. CA stands for certificate authority.

| Task | Responsible party |
| --- | --- |
| Restricting tunnel access so only Anthropic can send requests | Anthropic |
| Validating your server certificate against your CA before sending requests to the proxy | Anthropic |
| Sending Claude's requests only to tunnels your organization owns | Anthropic |
| All content and traffic passing through the tunnel | Your organization |
| Protecting the connect token, setup token and TLS private keys with secrets-management controls | Your organization |
| Replacing the connect token, server certificate and CA in time | Your organization |
| Requiring OAuth on every MCP server | Your organization |
| Limiting each MCP server to the tools its purpose requires | Your organization |
| Restricting network access to the proxy and MCP servers | Your organization |
| Telling your Anthropic account team about a suspected compromise | Your organization |

Some rows are easy to confuse. Anthropic validates the server certificate, but renewing that certificate and guarding its private key remain with you. Anthropic restricts who can send requests into the tunnel, but access to the proxy from inside your network is yours to limit, and the proxy doesn't authenticate its caller. The tunnel also doesn't authenticate to your MCP servers, so the OAuth requirement has to be enforced on each server.